**What happens if I type /hookify with nothing after it?**

Run without arguments, `/hookify` makes the Hookify plugin analyze your recent conversation with Claude and auto-generate rules from the behaviors you corrected there. Hookify is a Claude marketplace plugin whose rules are markdown-based guardrails that warn about or block unwanted behaviors. The bare command is therefore the route to take when you have already been correcting Claude during a conversation and want those corrections turned into rules.

```
/hookify
```

The other way to use the same command is to add an explicit instruction in natural language, such as `/hookify Don't use console.log in TypeScript files`, which creates a rule from what you wrote.